Multi-region endpoints on Claude Models on Google Cloud (Google managed) route requests dynamically within a geographic area. They are offered alongside global endpoints starting with Claude Sonnet 4.5, Claude Haiku 4.5, and Claude Opus 4.5. A third type, the regional endpoint, is offered for Claude Sonnet 4.6 and earlier models. On price, the global endpoint is the baseline, and both the multi-region and the regional types include a 10 percent premium over it.